No pass/fail wording is allowed unless a sourced threshold backs it; binder designs are compared with reference proteins when some are at hand. The quantities involved include charge (pI, net charge, largest ± patches), hydrophobic patch and SAP-like maxima split by interface and free surface, exposed liabilities with interface membership, aggregation-prone windows, protease-exposed sites and stability/designability proxies. Also recorded are interface His, a recommended free terminus, host/A280/gene-synthesis notes, the intended format with its PK (pharmacokinetic) implication, and epitope density if computed. Anthropic's binder-gauntlet dossier template titles this part Developability.